**Quick one: padding and separator for line numbers in Claude memory tool file views?**

Right-align each number in a 6-character field padded with spaces, then put a tab before the line's content. Counting begins at 1. The recommended `view` result for a file opens with a header that names the path:

```text
Here's the content of /memories/todo.txt with line numbers:
     1	Call the supplier
     2	Update the roadmap
```

There is one exception for very large files. When a file has more than 999,999 lines, your handler should skip the content and return this error: "File {path} exceeds maximum line limit of 999,999 lines."